Consider a repository whose default branch is protected, with one pull request aimed at that branch and another aimed at a feature branch that has no ruleset. Both reviews draw their instructions from the default branch's copy. Each receives the root instructions, any included files, and most subdirectory files, for example one under `services/billing/`. This is how Claude Code's Code Review resolves `REVIEW.md` whenever the default branch is protected and the target isn't another ruleset-protected branch.